**Eager tool dispatch**

Eager tool dispatch means that the harness executes each tool call as soon as its arguments finish streaming, while the model is still streaming other parallel tools or content blocks. The Claude Agent SDK does this by default. The authors of Anthropic's commerce agents guide (September 2, 2026) reported seeing it take multi-second gaps down to a few hundred milliseconds. For maximum latency gains, they advise prompting the model to emit its slowest call first.